**Editing pass: labels for an Access Transparency dashboard**

A team that uses the Claude API with customer-managed encryption keys (CMEK) built an internal dashboard on Access Transparency, the feature that reports human access by Anthropic personnel to the Compliance API Activity Feed. Four draft labels overstated what the data shows, and each was rewritten.

| Draft label | Revised label |
| --- | --- |
| "0 events: content untouched" | "0 events: no human views of covered content recorded" |
| "Live access monitor" | "Access events, delivered within 2 business days" |
| "Human reads (from KMS log)" | "Human reads (from Access Transparency feed)" |
| "Record verified" | "Transparency log (beta) proofs checked" |

**First row.** An empty feed says that nobody at Anthropic has viewed the organization's covered content. It makes no claim about automated systems, which may have processed that content without generating `anthropic_access` events.

**Second row.** Events can trail the access by as much as 2 business days. Today's count may still grow, and any SIEM alert or scheduled export behind the dashboard needs a lookback window of the same length.

**Third row.** An organization that has both CMEK and Access Transparency should take per-access data from the feed. The cloud KMS audit log gets its own panel, where it independently confirms patterns of key usage. Because keys are briefly cached, its decryption entries do not map one to one onto human reads.

**Fourth row.** Fetching events does not by itself prove that they are unaltered. That check uses the organization's transparency log, a beta, append-only, signed record of Access Transparency events. The team shows this label only after validating the log's inclusion and consistency proofs on its own infrastructure, and the log holds events recorded after its creation.